**The `\n\nAssistant:{` prompt ending**

`\n\nAssistant:{` is how the keyword prompt ends in the Claude Cookbook's Pinecone retrieval-augmented generation recipe, published February 18, 2024 for the older claude-2.1 model. The brace is typed as `{{` because the prompt is a Python f-string. Ending this way has claude-2.1 continue a JSON object that is already open. The code then prepends the opening brace to the completion, where `get_completion` is the recipe's wrapper around `client.completions.create`.

```python
def create_keyword_prompt(question):
    return f"""\n\nHuman: Given a question, generate a list of 5 very diverse search keywords that can be used to search for products on Amazon.
The question is: {question}
Output your keywords as a JSON that has one property "keywords" that is a list of strings. Only output valid JSON.\n\nAssistant:{{"""

keyword_json = "{" + get_completion(create_keyword_prompt(USER_QUESTION))
```